A fitness-coaching startup builds on Claude Platform on AWS. Its chat screen answers quick questions about stretches, and a background agent assembles twelve-week training plans. A teammate proposes trying a Claude Mythos model for the plans and asks which models can vary their reasoning by request.

The feature is adaptive thinking, in which Claude determines whether to think and for how long on each request. On Claude Platform on AWS it is available through both the Messages API and Managed Agents on Claude Fable 5.2, 5.1 and 5; Claude Opus 5.6, 5.5, 5, 4.8, 4.7 and 4.6; Claude Sonnet 5.6, 5.5, 5 and 4.6; and Claude Haiku 5.5. No Claude Mythos model is listed, so the planner needs a Fable, Opus, Sonnet or Haiku choice from that list.

The chat screen can send `thinking` as `{"type": "adaptive"}`. In Managed Agents, the feature is always on.